**Q: My Ruby app raises `NotImplementedError` on user profile calls to Claude Models on Google Cloud (Anthropic managed). Does that mean the platform lacks the feature? A Go service is next on my list.**

The platform has the feature, and the error comes from your client version. The Ruby SDK raises `NotImplementedError` for these calls before version 2.3.0, so upgrade to the latest client. The Go SDK has the same threshold with a different symptom: before 2.3.0 it offers only `client.Beta.UserProfiles`. Check the Go service's version before you start.

If upgrading has to wait, calling the organization-level base URL is the other route. Claude Models on Google Cloud (Anthropic managed) supports create, retrieve, list and update for user profiles, while delete isn't documented there.